**My error handling covers the published Managed Agents workflow limits (threads, agents, lifetime, open runs). Is that the full set of failures?**

It isn't. For dynamic workflows (beta), the Claude Managed Agents server has further limits and rules for workflows, the programs agents write to run other agents, and they aren't listed. Each such problem sends you a `workflow_run.error`. What follows depends on timing:

- **Over one of those limits when the agent starts the run:** the server refuses the start, and no run exists.
- **Over one of those limits later:** the run can end with `unknown_error`.
- **Found after the start to break a rule other than a limit:** the run can end with `program_error`.

Handle `workflow_run.error` generally, including the case where no run was created.